Claude Security, the scanning plugin for Claude Code, moves each possible flaw through three steps. It begins as a **lead**, which is a place in the code that a researcher agent reports. It is next a **candidate**, on which two or three verifier agents vote during the Panel stage of the scan. It becomes a **finding** when the verifiers confirm it and the report lists it. Findings are shown when the scan ends.